One HD frame per second, encoded as JPG, is how the Zoom plugin's example configuration captures a shared screen through Zoom RTMS. JPG corresponds to codec value 5 and HD to resolution value 2, and the frame rate is set to 1. This partner-built plugin, found in Anthropic's knowledge-work-plugins repository, places those three values in its complete `mediaParams` configuration object under the screen share key, which is named `deskshare`:

```javascript
deskshare: {
  codec: 5,         // JPG
  resolution: 2,    // HD
  fps: 1
}
```